**Q: The inbox-manager skill in Anthropic's Small Business plugin sorts mail and drafts replies. What is it actually supposed to deliver at the end?**

An email digest. The skill's digest format reference, in the GitHub repository anthropics/knowledge-work-plugins, says: "The digest is the product. Everything else this skill does is upstream of it." The digest is the short summary that the business owner reads to see what came in and what needs them.

It has a length target of ninety seconds to read, and the reference pictures the owner holding coffee while reading. When a digest takes longer than that, the reference blames the triage, meaning the sorting of incoming mail. In its words, "the triage was too loose, not the format too tight."